**We have two organizations on the Claude API: one for internal experiments and one that serves paying customers. Which should hold the user profiles for our new Microsoft Foundry traffic?**

Use the one that serves your customers. If you serve end customers on the Claude API, create every user profile in that organization. The one you keep for your own usage shouldn't hold them, and you shouldn't open a new organization for Foundry or for any other platform.

The rule covers Microsoft Foundry, Amazon Bedrock and Claude Models on Google Cloud (Google managed). Following it gives each end customer one user profile and one ID across the Claude API and those three platforms. Settle this before linking, because you can't unlink an account or project yourself.